Consider extracting a phone number from sales emails when only some emails include one. With Claude structured outputs on a supported model such as `claude-haiku-5-5`, a mandatory string field can end up holding an invented number for an email that had none. An optional field can be omitted for an email that clearly listed a number. The schema design that addresses both is a `phone` property that remains required and also accepts `null`.